**What is a fallback credit token tied to on Bedrock and Google Cloud?**

*We call Claude through Amazon Bedrock and never set up anything like a workspace. When a refusal gives us a credit token for a cheaper retry on another model, what is it attached to?*

It's attached to your caller identity. Amazon Bedrock, including bedrock-runtime, has no workspaces, and neither does Claude Models on Google Cloud (Google managed). On those platforms the `fallback_credit_token` is bound to the identity making the call, so send the retry under the same identity that received the refusal.

Fallback credit is in beta on the Messages API there, and you enable it with the `fallback-credit-2026-07-01` beta on the first request and the retry. On Google Cloud, this binding is specified for the Google managed offering.